Two IDs are required to read a single credential through the Claude Tag API, a beta for Claude Enterprise organizations only: the credential's own ID, which starts with `apc_`, and the ID of its Claude Tag Bundle, which starts with `capp_`. In Python, pass the first by position and the second under the keyword `bundle_id` to the `retrieve` method:

```python
client = anthropic.Anthropic()

credential_id = "apc_01SvpyRQK3nN6eH9uhRA7n1q"
bundle_id = "capp_011CZkZjLP1cWxj5EtMmdgbq"

credential = client.beta.organization.claude_tag.bundles.credentials.retrieve(
    credential_id,
    bundle_id=bundle_id,
)
print(credential.display_name)
```